A student reading through an agent chat app has two questions: where raw agent events become the messages shown in the chat, and how the app knows which IDs to use when it calls the API. In Deal Desk, the Claude Managed Agents workshop sample in anthropics/cwc-workshops, both answers are in the `lib/` folder.

`lib/chat.ts` is the reducer that turns events into chat messages. `lib/anthropic.ts` holds the Anthropic client and looks up IDs from `.env`. Those IDs come from the idempotent provisioning scripts in `bin/`, which hit the Managed Agents API once and write the IDs into `.env`, a file both apps read.

She can open either file in `starter/` or in `solution/`, because the lib code is identical in the two apps. Only the route handlers under `app/api` differ.